One request asks for a simulation of a swinging pendulum, and another asks how a hinge, a pin, and a bracket join and move. The first is handled by writing code, the same route that produces a 3D scene or an animated explainer. The second calls for reasoning about how physical parts fit and operate as a group. Claude Opus 5.6 is able to do both.